**We have two features built on Claude's web fetch tool: one reads reference articles, the other checks a live scoreboard page. Same cache setting for both?**

No, configure them differently. The article reader should keep `use_cache` at its default of `true`, which allows the tool to return cached content. Bypassing the cache makes fetches slower, and stable articles gain little from it.

The scoreboard is a rapidly changing source, one of the two situations where disabling the cache is justified. The other is a user who explicitly asks for fresh content. For those requests, set `"use_cache": false` in the tool definition and accept the added latency.

The parameter requires `web_fetch_20260309` or a later version such as `web_fetch_20260318`, so the scoreboard feature can't stay on `web_fetch_20250910` or `web_fetch_20260209`.